Picture two calls waiting on you in a Claude Managed Agents (beta) session with async tools, where the agent calls its tools from scripts. You answer one of them. As the server starts running the thread again, a `session.error` event arrives with a `retry_status` of type `exhausted`, and the error comes from outside a model request. The second call is still unanswered, so the server leaves the scripts open. The thread goes idle with the same reason it had before your answer: `requires_action`.